A consultant preparing a client demo on budgeting tools runs the step that creates the cloud agent and gets back a 403. A teammate on another organization's account sees a 404 at the same step.

Both status codes are covered by one entry in the common failures of the copilot-kit-ag-ui finance assistant quickstart in anthropics/claude-quickstarts. A 403 or 404 from `ant apply`, the provisioning command, has two possible causes. The organization may lack access to the Managed Agents beta, in which Anthropic hosts the agent loop and container. Or the model may be unavailable under the organization's data retention policy: the agent uses `claude-fable-5`, which needs 30-day data retention and is not available under zero data retention. The consultant checks those two properties of the organization.